**Output styles as an Agent SDK customization method**

Output styles customize Claude's behavior in the Claude Agent SDK through saved files. They are reusable across projects, managed with the CLI and the files themselves, suitable for version control, and scoped to either the user or the project. An output style makes additions and can also omit coding instructions. Tool guidance from the `claude_code` preset, the system prompt the Claude Code CLI uses, is preserved, and built-in safety is maintained.